# Three commits to one web fetch tool definition

A snow-report agent on the Claude Messages API summarizes ski resort pages with the web fetch tool. Its history shows how the cache and response options are added.

**Commit 1: stop serving stale snow depths.** Web fetch may return cached content, and these pages change quickly, so the added latency was accepted.

```json
"tools": [{"type": "web_fetch_20260309", "name": "web_fetch", "use_cache": false}]
```

The `type` is `web_fetch_20260309` because that is the earliest version with `use_cache`.

**Commit 2: drop raw pages from the season-history job.** This job fetches through code execution, where Claude runs code over the fetched pages, and it stores only the summary.

```json
"tools": [{"type": "web_fetch_20260318", "name": "web_fetch", "response_inclusion": "excluded"}]
```

The version had to rise, since `response_inclusion` begins at `web_fetch_20260318`. The commit message records two limits. First, token usage stays the same, because what Claude reads is the output of the code and not the removed blocks. Second, removal applies only to results consumed by a completed code execution call in the same response. A direct fetch, or one from a code execution call that paused, is returned whole so the client can send it back in the following request.

**Commit 3: use both options for the live job.**

```json
"tools": [
  {
    "type": "web_fetch_20260318",
    "name": "web_fetch",
    "use_cache": false,
    "response_inclusion": "excluded"
  }
]
```

This works because `web_fetch_20260318` accepts both parameters. Neither is available on Microsoft Foundry deployments hosted on Azure, which support only `web_fetch_20250910`.